**`inferenceVertexOAuthClientId` and Code sessions over SSH**

`inferenceVertexOAuthClientId` turns on Google sign-in in Claude Desktop on 3P, and whether that sign-in reaches Code sessions over SSH depends on the setup. With Claude Models on Google Cloud (the Anthropic-managed offering) and its default scopes, SSH sessions use this sign-in. On Vertex AI, or with wider scopes, the token stays on the local computer. In that case every user runs the following command on each Linux or macOS host:

```bash
gcloud auth application-default login --no-launch-browser
```